`next_message` on a Ruby tool runner does more than fetch Claude's reply: before returning, it executes the tools for that turn and appends their results to the history. The tool runner is the beta helper in the Ruby SDK for the Claude API that automates the tool-use loop. It provides no hook that hands tool results back, so read them from the last entry of `runner.params[:messages]` before the following request goes out. `LookupInvoice` is your tool class.

```ruby
client = Anthropic::Client.new
runner = client.beta.messages.tool_runner(
  model: Anthropic::Model::CLAUDE_OPUS_5_6,
  max_tokens: 1024,
  tools: [LookupInvoice.new],
  messages: [{role: "user", content: "What is the total on invoice 88?"}]
)

message = runner.next_message
tool_results = runner.params[:messages].last
```